**Upgrading Claude Code without breaking sessions on other machines**

To roll out a new Claude Code version on storage that multiple machines mount, leave the existing versions untouched, add the new one in a separate directory next to them, and switch users to it. This layout keeps the executable of every running session available. The practice it replaces is the in-place npm upgrade, which removes the earlier binary even though other machines may still be executing it. That in-place upgrade is what `npm install -g` performs.